**Q: We moved our Claude Desktop config endpoint and left a 302 at the old URL. I assumed the app would follow it like a browser. Why is the fetch failing?**

Claude Desktop does not follow redirects when it calls your bootstrap server, the HTTPS endpoint at `bootstrapUrl` that returns a user's configuration. Any `3xx` is treated as an error, even when the redirect target is on the same origin. The request carries the user's bearer token, and refusing redirects prevents a same-origin open redirect from exfiltrating it. Set `bootstrapUrl` on the device to the URL that answers directly. Make sure the new endpoint also responds promptly, because the bootstrap request times out after 30 seconds.